**`evaluated_permission` on custom tool calls**

`evaluated_permission` carries the server's permission decision for one call to a Managed Agents custom tool. It appears on the call's `agent.custom_tool_use` event. The decision comes from `tools.custom.permission_policy`, which is set in the `anthropic_beta_agent` resource of the Anthropic Terraform provider and which the server evaluates for each call. The possible outcomes are allow, ask and deny.

```terraform
custom = {
  name              = "lookup_order"
  permission_policy = { always_ask = {} }
}
```